The Unwrap plugin's tool list in the Claude marketplace reaches beyond feedback entries, segments and groups. It includes two documentation tools, `search_documentation` and `read_documentation_article`, two query tools, `query_support_iq` and `query_manual_qa`, and two focus area tools, `find_focus_areas` and `review_focus_area`. Unwrap is a plugin for searching and analyzing customer feedback.